`deskshare` is the key that configures screen share in `mediaParams`, the example complete Zoom RTMS media configuration from the partner-built Zoom plugin in Anthropic's knowledge-work-plugins repository. The block holds three fields. `codec: 5` chooses JPG, `resolution: 2` chooses HD, and `fps: 1` asks for one frame per second. The plugin's RTMS reference describes JPG as good for static slides and a low frame rate as suited to slides.

```javascript
deskshare: {
  codec: 5,         // JPG
  resolution: 2,    // HD
  fps: 1
}
```